**Briefing: Fixing and Changing Campaigns with the Realize Plugin**

*Subject.* This briefing covers the Realize Plugin from the Claude plugin marketplace, with a focus on two components, one that works out what is wrong with a campaign and one that writes changes.

*What ships in the plugin.* The listing names the Realize MCP, whose connection goes to `mcp.realize.com`, and seven further items: `accounts`, `campaigns`, `diagnose-tracking`, `discovery`, `manage-campaigns`, `optimize-campaign` and `realize-analyst`.

*Finding the problem.* `optimize-campaign` handles a Realize campaign in either of two situations: the campaign is underperforming, or it had a discrete performance event. The component diagnoses the campaign and prescribes fixes. Before it routes a case anywhere, it goes through 5 pre-checks, which the listing calls mandatory. A case in which something broke on a specific date is then sent to RCA, which commonly stands for root cause analysis.

*Making a change.* `manage-campaigns` uses the Realize MCP write tools to create and update three kinds of object:

1. Realize campaigns
2. native and display items
3. account-level conversion rules

Any write-intent request, that is, a request to change something in Realize, activates it. Asking to create, to edit, or to pause or resume are examples that the listing gives.

*How the roles differ.* The listing describes `optimize-campaign` as diagnosing and prescribing, and `manage-campaigns` as creating and updating. A user who asks why results dropped on a given date has a case for the first. A user who says to edit or pause a campaign has made a write-intent request, which activates the second.